Elena manages forty engineers and keeps reminding them to type `/code-review` in Claude Code before opening pull requests. Some forget. She wants each pull request on GitHub checked whether or not its author remembers.

The product that fits is Code Review, a managed service that reviews every pull request on GitHub for an organization. The reviews happen automatically once an Owner or Claude Ship admin turns the service on, so Elena needs someone in one of those roles to enable it.

Despite the similar name, it is separate from the `/code-review` command. A developer types that command at the Claude Code prompt, it works on any plan, and it runs in the developer's own session, counting toward plan usage or API billing like the rest of that session.